**Comparison: Sound Edits and Picture Edits in the Descript Plugin for Claude**

The Descript plugin for Claude is an editor for both video and podcasts, and several of its listed features sort into those that change what the audience hears and those that change what it sees.

| | Sound | Picture |
|---|---|---|
| Corrections | Remove filler words and long pauses; reduce background noise with Studio Sound | Blur or replace the background; fix eye contact so the speaker looks directly into the camera |
| Additions | Background music; stock sound effects | Titles, lower thirds, animated text, and b-roll |

Two of the picture terms come from video editing. A lower third is text placed in the lower part of the frame, and b-roll is supplementary footage. On the sound side, music can be timed to the speech: the plugin can put music in the intro and lower it when speaking starts.

Other features act on the content of a recording. Editing video by transcript lets the user ask Claude to cut a section by what was said, trim an intro, or remove a retake. The social clips feature selects material and also reframes it, since it finds the strongest moments in a long recording and cuts them as vertical clips with captions and speaker cropping.